**Feature helper getters on `IZoomVideoSDK`**

The `IZoomVideoSDK` singleton of the Zoom Video SDK for Linux hands out the feature helpers. The Zoom plugin's video-sdk skill lists these getters: `getAudioHelper`, `getVideoHelper`, `getShareHelper`, `getChatHelper`, `getRecordingHelper`, `getLiveStreamHelper`, `getLiveTranscriptionHelper`, `getCmdChannel`, `getPhoneHelper`, `getCRCHelper`, `getWhiteboardHelper` and `getSubSessionHelper`. One of them does not end in "Helper": `getCmdChannel` returns an `IZoomVideoSDKCmdChannel`.

```cpp
IZoomVideoSDKAudioHelper* audio = video_sdk_obj->getAudioHelper();
IZoomVideoSDKVideoHelper* video = video_sdk_obj->getVideoHelper();
```